Grace maintains her team's shared settings on Windows. After an update, two permission rules give her trouble:

```
Bash(ls) x
Edit(C:\dir\(name)\**)
```

Claude Code 2.1.260 changed how both are reported. The first rule has text after the closing parenthesis. Rules written that way never matched anything, and they used to be silently ignored. As of 2.1.260 they are reported as invalid settings, so Grace learns that the rule was doing nothing.

The second rule is ambiguous because `\(` is read as an escaped parenthesis rather than as a path separator. The release improved the settings error for such rules so that it suggests an unambiguous spelling, which Grace can use to rewrite the path.